A startup's finance-minded CTO is reviewing a research agent that reads a great many web pages. She wonders whether the strongest model could do the planning while cheaper ones do the reading, and how to compare that fairly against one strong model doing everything.

`CMA_plan_big_execute_small.ipynb`, a Claude Managed Agents notebook in anthropics/claude-cookbooks, examines these orchestrator-pattern economics. A frontier orchestrator delegates the token-heavy web reading to cheap parallel workers. The setup is measured against a rigor-matched solo-frontier control, meaning a single frontier model held to the same rigor.

Costs are metered per thread with `usage.list_cost`. Since the work fans out to parallel workers, the notebook uses a session `budget` as the fan-out guardrail. A budget's amount is given in cents, so "500" is $5.